Over a session's life you might limit its spending, revise the limit, and finally drop it. Claude Managed Agents (beta `managed-agents-2026-04-01`) handles all three steps with the same HTTP verb when you call the API without an SDK. The limit has to go in the creation body sent to `/v1/sessions`, because it cannot be attached later. Revisions go to the session's own URL, `/v1/sessions/$SESSION_ID`, and the revised figure has to be greater than the consumed list cost. Dropping the limit uses that URL too, with the body `{"budget": null}`, and is irreversible. The field involved is `budget`, and each of these requests is a `POST`.